**I spent weeks tuning our thinking budget on Claude Opus 4.6. Surely that number tells me which effort level to pick?**

That number isn't the input to use. When a Claude API request moves from extended thinking (`thinking.type` `"enabled"` with `budget_tokens`) to adaptive thinking (`thinking.type` `"adaptive"`), the old budget should not be translated into an effort level.

Choose `output_config.effort`, the setting that controls depth under adaptive thinking, in two steps. First, take the effort level recommended for your model, Claude Opus 4.6 in this case, as the starting point. Second, run your own evaluations at different levels and compare the results. If you built test cases while tuning the budget, they can serve for that comparison, and the level you ship should come from it.